**Comparing a Managed Agent's settings with the security guide from Claude Code**

To see how a single Managed Agent's configuration lines up against the guide titled "Secure your Managed Agents deployment", Claude Code can read that agent's settings and report both the matches and the differences. Two things are needed first: the `ant` CLI, and Claude Code at v2.1.304 or newer. The workflow lives in the bundled `/claude-api` skill and is started with `/claude-api managed-agents-secure [<agent-id>]`, covering one agent per run.